**Troubleshooting: a RAG pipeline sends Claude the wrong chunk**

*Symptom.* In a retrieval-augmented generation (RAG) application, where document chunks are retrieved and placed in Claude's prompt, the chunk selected for a question has little to do with it.

*How selection should work.* The application asks the vector database, which holds the chunk embeddings (numerical vectors), for the stored embedding nearest to the query's embedding. Nearness is judged by cosine similarity, meaning the cosine of the angle between the vectors.

*Check 1: which scale are you reading?* Two related measures run in opposite directions.

| Relationship between vectors | Cosine similarity | Cosine distance |
|---|---|---|
| Same direction (very similar) | 1.0 | 0.0 |
| Perpendicular (unrelated) | 0.0 | 1.0 |
| Opposite directions (very different) | -1.0 | 2.0 |

Cosine similarity spans -1 to 1, and higher values indicate a better match. Cosine distance, the term that often appears in vector database documentation, equals 1 - cosine similarity, so the best match has the smallest number. Code that receives distances and keeps the largest one picks the least relevant chunk. Confirm which measure your results report, then keep the highest similarity or the lowest distance.

*Check 2: which model embedded the query?* The user's question must go through the same embedding model that produced the chunk embeddings. Compare the model used at query time with the one used when the documents were processed.

*Check 3: was the query normalized?* Normalization scales a vector to a magnitude of 1.0. It applies to the query embedding as well as the stored ones, and it happens before the comparison.